# Troubleshooting Claude Tag Hosts and Allow Entries

These entries apply to domain entries (allow or block rules on a Claude Tag Bundle) created with the Claude Tag API, which is in beta for Claude Enterprise organizations.

**The host was written as a URL.** Values such as `https://example.com`, `example.com:443` or `example.com/docs` are not valid hosts, because a host can't carry a scheme, port or path. Put the bare name in `hosts`, and use `ports` and `path_patterns` for the rest.

**`localhost` is refused.** The API rejects any name that has no dot in it.

**`*.com` is refused.** A wildcard over a top-level domain isn't accepted. Narrow it to something like `*.example.com`.

**`*` doesn't work in this entry.** The all-hosts value has two conditions: the entry must be an allow entry, and `*` must be its only host. It can't go in a block entry or share a list with another name.

**Subdomains match but the main site doesn't.** `*.example.com` matches hosts beneath `example.com` at any depth and excludes `example.com` itself. List both forms to cover both:

```json
{
  "match": {"hosts": ["example.com", "*.example.com"]},
  "action": {"type": "allow"}
}
```

**`ports` was set to `null` on an allow entry.** Only a block entry can use `null` there to mean every port. An allow entry has to give its ports as a list. For `methods` and `path_patterns`, `null` means every method or every path.

**The allow entry exists, but Claude still can't reach the target.** In an environment that Anthropic hosts, three destinations lie beyond what any allow entry can grant: HTTPS on a port other than 443, a non-HTTP protocol such as SSH, and a private network address. Editing the match fields won't open them.